Claude Opus 4.5 stops answering requests on a platform once it retires there; requests sent to it on that platform fail. In its deprecation notice of November 23, 2026, Anthropic advised users to change Claude Opus 4.5 anywhere they have set it, and to ask their administrator to change any model the administrator set.